**Our team runs several different coding agents inside E2B sandboxes, not only Claude. Does the Ory plugin offer any way to put Ory's access control in front of all of them?**

It does, through the ory-e2b-sandbox skill in the Ory Agent Plugin for Claude Code. The skill scaffolds a sandbox template for E2B (e2b.dev), and that template boots with @ory/claude-code already installed. According to the skill's description, the result is that every Claude, Codex, Gemini, OpenClaw or OpenCode session running inside the sandbox is gated by Ory auth. The gating applies to sessions running inside the sandbox, and those five agents are the ones the description names.